Compliance API support for deleting projects in Claude's new projects experience arrived on December 11, 2026. The API could remove such a project and could remove its files. The operation reaches further than the project record, because the project's remote sessions are deleted along with it. Any chat that continues in one of those remote sessions can be affected. Before sending the delete request, export whatever you must keep.